Tobias followed the guide "Build your first MCP server for Claude" to make a small recipe-planning connector. Now he wants the server to ask the cook how many servings to plan in the middle of a tool call, but his installed package goes no further than Model Context Protocol (MCP) specification version 2025-11-25.

What he wants is MCP elicitation, a form or link request sent to the person using Claude, and it should target specification version 2026-07-28. The guide installs `@modelcontextprotocol/sdk` 1.x, which stops at 2025-11-25, a version on which forms and links in Claude can't be relied on. Tobias should move to `@modelcontextprotocol/server` 2.x, or to `mcp` 2.x if he writes the server in Python. His endpoint should still serve older specification versions alongside 2026-07-28.